Whether it is on and which model gives the advice are the only two things a developer specifies when giving a Claude Managed Agents (beta) agent a model to consult during a turn. The first choice goes in `type` with the value `"enabled"`, the second goes in `model` as a model ID, and no third setting exists. Together they form the `advisor` member of `multiagent`, shown here in Python SDK form:

```python
multiagent={
    "type": "multiagent_20261001",
    "advisor": {"type": "enabled", "model": "claude-opus-5-6"},
}
```